**From cut-off output to a new turn**

Text from a Claude Managed Agents (beta) agent stops mid-sentence, and shortly afterward the agent begins a different task. Between those moments the stream reports the stop request and then `session.status_idle`, which marks the end of the abandoned turn. Only after that does the message queued behind the request start a turn of its own. Model output halts at once, but the stop can apply later if tool calls are executing, and the idle event may be absent if an open workflow run is still running. This sequence is what a `user.interrupt` event sets off.